Each time Noor starts Claude Code, she first unsets her deployment token and renames a file of service passwords so that shell commands can't pick them up. Sometimes she forgets to undo it.

Claude Code's Bash sandbox, available on macOS, Linux and WSL2, has settings that replace this ritual. `sandbox.credentials` denies or masks credential files and variables for sandboxed commands. Under it, `sandbox.credentials.envVars` denies or masks an environment variable, which suits her token. `sandbox.credentials.files` blocks or masks reads of a credential file inside the sandbox, which suits her password file.

These three keys can go in any settings file: `~/.claude/settings.json` (user), `.claude/settings.json` (project), `.claude/settings.local.json` (local) or the managed settings an organization deploys. They act on sandboxed commands, and `sandbox.enabled` is the key that turns sandboxing on.